Retries on 429 responses were once lost, with no warning, for everyone using the netstandard2.0 build of the official C# SDK for the Claude API. Writing the status as a numeric cast would have preserved them:

```csharp
(HttpStatusCode)429
```

Instead, the code had been wrapped in a compile-time guard because netstandard2.0 lacks the named enum member. As the CLAUDE.md of anthropics/anthropic-sdk-csharp records, that member was `HttpStatusCode.TooManyRequests`.